**Prompt caching prices in the Claude API**

Prompt caching in the Claude API prices writes and reads differently. A cache write, which stores repeated request text, costs 25% more than normal input. A cache read, which reuses that text, has a price that depends on the model:

| Model | Read price, share of normal input |
|---|---|
| Most models | 10% |
| Claude Opus 5.5, Claude Sonnet 5.5 | 5% |
| Claude Fable 5.2, Claude Fable 5.1 | 2.5% |

No single read figure applies to every model.